OpenTelemetry tracing for Claude, taken as a whole feature, is stable on seven platforms:

- Claude API
- Amazon Bedrock
- Amazon Bedrock (bedrock-runtime)
- Claude Platform on AWS
- Claude Models on Google Cloud (Anthropic managed)
- Claude Models on Google Cloud (Google managed)
- Microsoft Foundry

The feature consists of SDK tracing and API tracing. API tracing has narrower support, covering only the Claude API, Claude Platform on AWS, and Claude Models on Google Cloud (Anthropic managed).